**I heard Claude Desktop supports Linux now, so I can put it on my Fedora workstation and inside WSL on my Windows PC, right?**

Neither machine should get the Linux desktop app. The Linux beta of the Claude desktop app is for Debian-based distributions (Ubuntu 22.04 or later, Debian 12 or later). Fedora isn't Debian-based, and neither is Arch, so on those systems you run the Claude Code CLI, the command-line version, instead of the desktop app.

For the Windows PC with WSL 2, install the Windows version of the Claude desktop app on Windows itself. You then run your sessions inside your WSL distribution from that Windows app.